**Seeing recent output from every server at once**

A travel-booking platform runs several servers of self-hosted Claude Managed Agents on Kubernetes. Its operator has been opening each pod's output one at a time, hunting for an error.

Two commands replace that routine. She first sets `$server` to the name of the server's Deployment, then prints the migration log (the database schema change that runs before servers start) and the end of each server's log, all in one terminal:

```bash
server=$(kubectl -n cma-server get deployment -l anthropic.com/role=server -o jsonpath='{.items[*].metadata.name}')
kubectl -n cma-server logs job/$server-migrate
kubectl -n cma-server logs -l anthropic.com/role=server --prefix --tail=20
```

The last command selects the servers by label and shows only the tail of each log. When the error happened earlier than that tail reaches, she swaps `--tail=20` for `--tail=-1`, which gives the whole server log to search.